**Q: Which discoveries does Anthropic's bio-research plugin treat as top-tier basic science, and should my thesis project be aiming there?**

The plugin's Optimization Function Selection skill names RNA interference and biomolecular condensates as "Landmark" discoveries. They score high on both axes of its Basic Science framework: how much was learned, and how general or fundamental the object of study is.

The skill cautions that such projects are rare and that you shouldn't expect every project to reach that level. The target it sets is to score well on at least one of the two axes, since in this framework a high score on either one yields substantial impact.